The icd10-cm-skill in the anthropics/healthcare repository depends on the ICD-10 Codes connector for every diagnosis lookup, and it defines what happens when that connector is missing: "If the connector's tools are not available, stop." Claude is then to tell the user that the ICD-10 Codes connector needs to be installed or enabled. It is not to produce codes from memory, since the skill identifies codes recalled without verification as the place where stale-code-set errors come from.